# Questions and answers: scheduling, tracking, and risk in the campaign-plan brief

These answers cover the execution sections of the brief produced by the campaign-plan skill in Anthropic's Marketing plugin.

**How is the work scheduled?**
The Content Calendar runs week by week, or day by day when a campaign is short. It is a table with five columns: Week, Content Piece, Channel, Owner/Notes, and Status. Key milestones, deadlines, and dependencies between pieces appear there, as in the skill's example "landing page must be live before paid ads launch".

**Where are the required assets listed?**
Content Pieces Needed names every asset and its type, describes briefly what it should contain, and suggests a creation timeline. Priority is given as must-have or nice-to-have.

**How many metrics does the brief define?**
Success Metrics has a primary KPI (key performance indicator) with a target number and 3-5 secondary KPIs. Tracking methods for each metric and a recommended reporting cadence are included.

**Can past results shape the targets?**
They can if a product analytics tool is connected. In that case the skill tells Claude to reference any available historical performance benchmarks when setting targets.

**What happens with money?**
If a budget was provided, the brief splits it by channel or activity and shows production costs versus distribution costs. The recommended contingency is typically 10-15%.

**Does the brief address what could go wrong?**
It identifies 2-3 potential risks and pairs each with a mitigation strategy. Timeline, audience mismatch, and channel underperformance are the skill's examples.

**How does the brief end?**
Next Steps lists immediate action items, needed stakeholder approvals, and key decision points.